**403 from the Claude Tag API, `error_code` absent. Nothing to look up. Ideas?**

Check two causes in this beta, Claude Enterprise-only API.

First, consider where the request came from. If it was sent from a Claude sandbox with restricted network access, send it from outside the sandbox.

Second, find out whether your organization uses a customer-managed encryption key (CMEK). With CMEK, any request for the repositories, plugins, credentials or domain entries of a Claude Tag Bundle can return `403`. That includes reads, so a failing list call fits this cause too. Ask your Anthropic account team which restrictions on Bundle changes apply to your organization.